**Glossary: names you will meet in Claude API tooling**

**Official tooling.** The software that Anthropic itself publishes for building with the Claude API. It comes in four kinds: a CLI, client SDKs, a Terraform provider, and libraries and integrations.

**`ant`.** Anthropic's command-line tool. It is meant for shell scripting and for interactive work at a terminal, and it offers typed flags and response transforms. Its releases are published at `github.com/anthropics/anthropic-cli`.

**Client SDK.** A general-purpose client for the Messages API, written for one programming language.

**`anthropics/anthropic`.** The official Terraform provider. It manages Claude Platform resources, workspaces and agents among them, as code. The style is declarative: resources are described in configuration.

**Library or integration.** A package or compatibility layer that presents Claude inside another framework's API surface instead of exposing the Messages API directly. Members of this category are not general-purpose Messages API clients.

**Apple Foundation Models library.** An integration delivered as a Swift package. It makes Claude available through Apple's `LanguageModelSession` API.

**OpenAI SDK compatibility.** An integration that lets a developer reach Claude through the OpenAI SDK surface.

Two pairs of entries are easy to confuse. The `ant` tool and the Terraform provider both sit outside application code, but `ant` serves scripts and interactive sessions while the provider holds resource definitions. Client SDKs and integrations both appear inside application code, but only a client SDK is a general-purpose Messages API client.